**Our CI job pushes agent definitions from the repo to Claude Managed Agents with `agents.update()` and never passes `version`. If two updates land at about the same time, will one of them error out?**

Neither will. With `version` left off, an agent update in Claude Managed Agents applies unconditionally. The most recent update replaces the concurrent one silently, and both callers see no error.

That behavior fits your setup as long as the CI script owns the agent. Hand-rolled sync loops that push checked-in definitions are the intended use for omitting `version`. If people also edit that agent directly, a CI push can overwrite their change without warning. Callers that need to detect such a collision should supply `version`, which returns a 409 when it doesn't match the current one.